Managing millions of ads at the same time across multiple platforms is the marketing task that Anthropic's guide "Building effective AI agents" describes. In this deployment, data is validated in real time and budget is allocated dynamically, with Claude orchestrating the whole digital customer acquisition process. The company that built its advertising automation this way is Advolve.